`Next`, `Current` and `Err` are the three methods used on the iterator that `client.Messages.Batches.ListAutoPaging` returns in the Claude Go SDK. That call lists Message Batches, which process Messages API requests asynchronously. `Next` serves as the condition of a `for` loop, `Current` gives the batch at hand so that its `ID` can be read, and `Err` is consulted once the loop is over to catch errors.

```go
iter := client.Messages.Batches.ListAutoPaging(ctx, anthropic.MessageBatchListParams{Limit: anthropic.Int(20)})
for iter.Next() {
    fmt.Println(iter.Current().ID)
}
if err := iter.Err(); err != nil {
    log.Fatal(err)
}
```